A test written for a proposal that is later rejected is wasted work. For that reason, a Model Context Protocol (MCP) Standards Track SEP that changes observable protocol behavior can become `Accepted` without a conformance test, and the test becomes mandatory only for the move from `Accepted` to `Final`. By then Core Maintainers have agreed that the feature belongs in the specification, and a reference implementation is already required at the same point. This timing comes from SEP-2484 (created 2026-03-27), which exempts Process and Informational SEPs.